**`sandboxclaims` verbs for cma-dispatcher on the claim path**

`sandboxclaims` is the resource in the `extensions.agents.x-k8s.io` API group on which Anthropic's `cma-dispatcher` holds the most verbs when it runs with `-claim-mode sandbox_claim`. The dispatcher gives each session of a CMA environment its own sandbox pod through Kubernetes Agent Sandbox, and on this claim path it does so by creating a SandboxClaim. Its namespaced Role must grant six verbs on `sandboxclaims`: create, get, list, watch, delete and patch. The direct path (`-claim-mode direct`) needs no SandboxClaim access.